**Billing channels for Claude on Google Cloud**

Google Cloud Marketplace is the billing channel for Claude Models on Google Cloud (Anthropic managed), where Anthropic operates the Claude API. Claude Models on Google Cloud (Google managed) is instead billed by Google Cloud, which treats it as Agent Platform usage. The channels differ, but charges from either one appear on your Google Cloud bill.